**More servers for the rush, then a refused upgrade**

A tax-season help desk for a bookkeeping app needed extra capacity, so an operator changed the number of running server copies outside the usual Helm workflow. Weeks later, the upgrade command fails with a conflict.

On Kubernetes, self-hosted Claude Managed Agents is upgraded with `helm upgrade`. If Helm reports a conflict on `.spec.replicas`, the meaning is that something besides Helm was the last to change the number of replicas, which matches what the operator did.

Read the error to see which fields are in conflict. When `.spec.replicas` is the sole one, repeat the identical command with `--force-conflicts` added. That remedy is conditional on the replica count being alone in the list, so confirm that no other field appears before using the flag.